The promptable classification on Claude Platform can come to apply to an offering that was designed as non-promptable, meaning designed with limits that the product enforces. The trigger is a gap in the limit that the builder can't close promptly. From that point the offering should be handled as promptable and meet the promptable requirements, which Anthropic lists under "Requirements for promptable and non-promptable offerings."